**What the next session reads first**

A fresh session taking over a half-finished improvement loop on a Claude-powered app needs the record on disk to continue from the exact stopping point. If the earlier session planned to write its record only at the finish, an interruption leaves that record unwritten. Writing after each round of eval hill-climbing avoids the loss. The successor then resumes from `_state.json` together with the `vN/` directories, which hold the individual rounds.